**Using the tool runner with my own browser driver: do I convert it into a tool definition first, and which flags turn on early start?**

No conversion is needed with the tool runner, the SDK helper that runs the agentic loop. Put the driver instance, a subclass of the beta `BetaAbstractBrowserToolset20260801`, straight into `tools`. Early start lets a call begin before Claude's response ends, and the example enables it with streaming plus an eager flag:

```typescript
const runner = client.beta.messages.toolRunner({
  model: "claude-opus-5-6",
  max_tokens: 1024,
  tools: [browser],
  messages: [{ role: "user", content: "Open example.com and tell me the page heading." }],
  stream: true,
  runToolsEagerly: true
});
```

Python's counterpart is `client.beta.messages.tool_runner` with `tools=[browser]`, `stream=True` and `run_tools_eagerly=True`. In TypeScript, `browser.toJSON()` is what you pass when you write the loop yourself without the runner.